An IT administrator at a logistics firm gets a ticket: an internal Python tool prints a warning about an outdated Claude Code installation on one workstation but not on the others. She wants to know where the message comes from and whether it deserves attention.

It comes from the Claude Agent SDK for Python. Version 0.1.1 added a minimum version check to ensure that Claude Code 2.0.0 or later is installed, and the SDK displayed a warning when it detected an older version, to help prevent compatibility issues. The fix is to bring that workstation's Claude Code up to 2.0.0 or later. She also tells the tool's developer about the other feature in 0.1.1: the `PermissionResult` types, which describe permission results, were aligned with the latest control protocol for better type safety and compatibility.